**Q: The deployment asks me for a tunnel ID and a domain. Do I generate those myself, or does someone give them to me?**

Someone gives them to you. In Claude Enterprise, an Owner or Primary Owner creates the MCP tunnel in claude.ai by going to **Organization settings > Tunnels** (https://claude.ai/admin-settings/tunnels) and clicking **Create tunnel**. The name entered there can't be changed afterward.

The Owner then copies two values and hands them to you, the engineer:

- **Tunnel ID**, which has the prefix `tnl_`
- **Domain**, which looks like `abc123.tunnel.anthropic.com`

Your organization needs access to MCP tunnels before the Owner can do this, and you request that access from your Anthropic account team.